Creator briefs, hooks for the first three seconds, scripts, product demonstrations and testimonials are among the topics that one Claude marketplace plugin lists for its 17 skills. The same listing also names vertical 9:16 production, captions, editing, creative variants, testing, measurement, localization and compliance. All of these relate to user-generated content (UGC) video ads, and the plugin is UGC Video Ads Skills - Automations.app.